**Q: Someone told me most of the code Anthropic ships internally comes from Claude rather than human engineers. Is that accurate?**

That matches what Anthropic says, with one precision about the wording. The page for Anthropic's webinar "How Anthropic secures its agents" describes Anthropic's own engineering as a place "where Claude writes most of the code we merge." So the claim concerns merged code. Anthropic raises the point because the webinar, scheduled for January 20, 2027, was to show how the company applies its agent security assumption, that any single layer can fail, in that engineering work as well as in its products.